A county runs several Claude for Government organizations on one shared billing account. Marcus owns the library system's organization and cannot find a credit balance on his Analytics page, while a tenant administrator down the hall sees one.

The balance is shown in the credit panel, which exists only in the **Self-managed tiers** view of the Analytics page. Within that view, the panel appears if the organization manages its billing account or is the only organization on that account. The library system shares its account and does not manage it, so Marcus does not get the panel. Tenant administrators see it either way, which explains his colleague's screen.

Where the panel is visible, it displays **Credits remaining** for the account the organization draws from, and beneath that, how much was used and how much expired.